**What type should my conversation history list be?**

*Learning the Anthropic C# SDK by building a code review bot. I need a collection for the history that mixes my messages, Claude's replies and an occasional new instruction. Can one list hold all of that?*

Yes: declare a `List<MessageParam>`. It accepts `UserMessageParam`, `AssistantMessageParam` and `SystemMessageParam` entries. For a follow-up turn that introduces an instruction, append Claude's reply, then the user's message, then the system message. Below, `first` is the response to the opening Claude Messages API call.

```csharp
List<MessageParam> messages = [new UserMessageParam { Content = "Review process() in utils.py." }];
var first = await client.Messages.Create(new MessageCreateParams
{
    Model = "claude-opus-5-6", MaxTokens = 1024, System = "You are a code reviewer.", Messages = messages,
});

messages.Add(new AssistantMessageParam { Content = first.Content.Select(b => new ContentBlockParam(b.Json)).ToList() });
messages.Add(new UserMessageParam { Content = "Now review the calling code." });
messages.Add(new SystemMessageParam { Content = "From now on, include type annotations." });
```